Gate 2, the cost margin, sets how much cheaper a candidate must be before an eval-driven Claude cost-reduction search adopts it. The candidate prompt edit, effort cut or model swap has to be strictly cheaper than the incumbent configuration beyond a margin registered before round 1. Cost is measured at the stated pricing basis: which price sheet, whether cache-adjusted, and promo or standard rates. The basis matters because one run's reported cost can diverge severalfold across bases.